Setting a workspace's rate limit programmatically, or checking from code which limits currently apply to an organization and its workspaces, is supported for Claude API organizations. Reading covers both levels, organization and workspace, while setting covers workspace rate limits. Claude Platform on AWS doesn't offer rate limit configuration for individual workspaces. The interface for these tasks is the Rate Limits API.